**Detecting that conversation history was compacted**

An agent built on the Claude Agent SDK can tell when its conversation history has been compacted by watching for a compact boundary message among the messages it receives. How to recognize it depends on the language. In Python, look at each `SystemMessage`, the type also used for session initialization, and check for the subtype `"compact_boundary"`. TypeScript gives the signal its own type, named `SDKCompactBoundaryMessage`.